Once a chapter is finished, a manuscript-editing agent no longer needs the long excerpts it fetched for it. Its developer plans to strip them from the message history in application code before the next Claude API call.

This is a client-side prune at a natural boundary, and it is a valid alternative to server-side context editing or compaction for long loops where bulky results pile up. It carries two costs. First, like every edit, it breaks the prompt cache from the edited point onward. Second, on models that run the preserved-thinking check, a client-side edit of earlier turns also invalidates the thinking that comes later in the conversation.

The prune therefore has to be gated on such models instead of running unconditionally. It should be skipped altogether if the loop is short or later chapters still depend on the removed excerpts.